# Worked example: from a feature question to a saved configuration

Consider a Claude Code slash command that sets up a plugin and must learn which features to enable. The command-development skill of the plugin-dev plugin lists selecting multiple items from a list among the inputs that simple arguments handle badly, along with weighing complex options that have trade-offs, decisions that need explanation, and interactive gathering of preferences or configuration. For such input it recommends calling the AskUserQuestion tool while the command executes.

The tool takes a `questions` array. Each question object has the full `question` text, a `header` of at most 12 characters, a `multiSelect` boolean, and `options` whose entries carry a `label` and a `description`. The features question from the skill's basic template fits that shape:

```typescript
{
  questions: [
    {
      question: "Which features do you want to enable?",
      header: "Features",
      multiSelect: true,
      options: [
        { label: "Auto-scaling", description: "Automatic resource scaling" },
        { label: "Monitoring", description: "Health checks and metrics" },
        { label: "CI/CD", description: "Automated deployment pipeline" },
        { label: "Backups", description: "Automated database backups" }
      ]
    }
  ]
}
```

In the template this is Q3, following Q1 on deployment target and Q2 on environments. The answers are written to `.claude/plugin-name.local.md`, as YAML frontmatter with a Markdown summary beneath:

```yaml
---
deployment_target: [answer from Q1]
environments: [answer from Q2]
features:
  auto_scaling: [true if selected in Q3]
  monitoring: [true if selected in Q3]
  ci_cd: [true if selected in Q3]
  backups: [true if selected in Q3]
---

# Plugin Configuration

Generated: [timestamp]
Target: [deployment_target]
Environments: [environments]
```

If the user picks Monitoring and Backups, the `monitoring` and `backups` fields become true in that file.